A Claude Code cloud session hosted by Anthropic can authenticate for git work without holding your git credentials or signing keys inside its sandbox. A proxy does the authenticating for it with scoped credentials, while the real credentials and keys are kept outside. This arrangement is the credential protection of Anthropic-hosted environments. For organizations that route sessions to a self-hosted environment, git credentials come from their own deployment.